**Token counting and code execution on the Claude API: are both under Legacy ZDR?**

The endpoint alone doesn't settle it. Legacy zero data retention (Legacy ZDR) is the arrangement in which Anthropic doesn't store prompts or responses at rest once the API response is returned, except where needed to comply with law or combat misuse. It applies to the Claude Messages API and the Token Counting API, but only for features that Anthropic's feature eligibility table lists as eligible. Code execution shows the limit: it uses `/v1/messages`, yet the table marks it "No", so it is not covered. Look up each feature your requests use, because any feature marked "No" falls outside Legacy ZDR even on a covered endpoint.